**Risks of disabling operator-only authentication**

Operator-only authentication lets your operator service account bill Linked billing customers without their tokens (Claude Platform OAuth, beta). With it turned off, every customer's requests depend on token refreshes. Losing a customer's refresh token means you can't bill them until they link again. Anything that stops refreshes, such as turning off **Offline access** or clearing the default workspace, makes every customer's requests fail as their access tokens expire.